**The action lifecycle in the email-agent demo**

The action lifecycle is a five-step sequence defined by the Actions Specification (v2) of the email-agent demo in Anthropic's `claude-agent-sdk-demos` repository. An action is a specific operation that a user triggers with one click in the chat interface. The steps run in this order:

1. The agent creates an action instance during the conversation.
2. The frontend renders action buttons.
3. The user clicks an action.
4. The backend executes the action.
5. The result is displayed in the chat.